Moving a request for a Verification Portal link from `api.anthropic.com` to Google Cloud (Anthropic managed) changes the credential as well as the address. The API key in `$ANTHROPIC_API_KEY` gives way to the output of a `gcloud` command:

```bash
gcloud auth application-default print-access-token
```

In both cases, the Claude API's Create Action URL call sends the credential after `Bearer` in the `Authorization` header, either as `Authorization: Bearer $ANTHROPIC_API_KEY` or as `Authorization: Bearer $(gcloud auth application-default print-access-token)`.